Deciding where spend controls need to change, and where they don't, begins with questions that Claude Enterprise usage and spend data can answer. What is the total spend on Claude? How is it distributed among members? How agentic is the work, meaning that Claude runs code or handles files? What is the money going toward? Is any member hitting a spend limit? These are starting points, alongside an admin's own questions, for planning the move to unified Claude, where chat and Claude Cowork share a conversation.